Text and dark contrast take the color `#264653`, while highlighting and backgrounds take `#e9c46a`, in one of the palettes defined by Anthropic's theme-factory skill. The dark color is named Deep Purple and the background color is named Warm Sand. These two roles belong to the Sunset Boulevard theme, whose file is `skills/theme-factory/themes/sunset-boulevard.md` in the anthropics/skills GitHub repository.